No open support tickets, 22 active seats out of 25, usage growth of 40% over the previous quarter, and a December quarterly business review that called the platform "essential to their workflow": together these make Pelledryn Data Sciences look like a safe renewal. In the Agent SDK workshop's account-intelligence breakout from Anthropic, they are the surface signals for account A-2201 and come from `customers.json`. The picture is misleading on its own, because the account's executive sponsor is leaving.